Which API should a museum's exhibit-research agent be built on? It queries a collection database, considers each record and decides what to look up next. The developer knows Managed Agents from another project, but this one may run on Claude Models on Google Cloud (Google managed) or on either hosting of Microsoft Foundry.

The step-by-step reasoning is interleaved thinking, or thinking between tool calls. For Claude Models on Google Cloud (Google managed), Microsoft Foundry (hosted on Anthropic) and Microsoft Foundry (hosted on Azure), the Messages API is the only API listed as supporting it. Managed Agents is listed with it on the Claude API, Claude Platform on AWS and Claude Models on Google Cloud (Anthropic managed).

The developer therefore builds on the Messages API with a model available on all three candidate platforms, such as Claude Sonnet 5.5. Interleaved thinking is on by default there as part of adaptive thinking.